Claude models that keep only the last turn's thinking treat older reasoning as removable. A thinking block is the content block that holds Claude's reasoning, and on these models the API strips such blocks from previous assistant turns. Stripped blocks contribute nothing to the `input_tokens` estimate from the token counting endpoint (`messages/count_tokens`), even though they appear in the `messages` list you sent. The exception is thinking in the current assistant turn, which does count toward input tokens. Models that keep all prior turns follow a different rule and count the earlier blocks.